Every evening a machine learning researcher leaves experiments unfinished, and he would like an agent to keep improving his scores while he sleeps, with no one awake to click "approve." Nuro offers a precedent. According to Anthropic's article of August 7, 2026, Nuro was running Claude Code auto mode across its research and engineering organizations. It used the mode to power overnight research agents that hill-climb evaluation metrics, meaning they push the scores upward step by step, and that return finished pull requests (PRs) for review by morning. Auto mode suits such runs because a classifier reviews each tool call in place of a prompt, and Anthropic says this lets Claude work autonomously for longer stretches. There is a limit: after three blocks in a row, or twenty across a session, Claude Code falls back to manual approvals.